**Q: If my Claude Code `rm -rf` blocker can't parse its input, does the command slip through?**

Not with the example `block-rm` scripts for `PreToolUse`. Both the Bash and PowerShell versions deny the tool call when the input is unreadable: they print deny JSON with the reason "Hook could not read its input" and exit 0. The Bash guard is:

```bash
COMMAND=$(jq -er '.tool_input.command // ""') || {
  echo '{"hookSpecificOutput": {"hookEventName": "PreToolUse", "permissionDecision": "deny", "permissionDecisionReason": "Hook could not read its input"}}'
  exit 0
}
```

The PowerShell script prints the same JSON when `$callInput` is still `$null` after the parse attempt. One case differs in Bash: if the input is readable but has no command, `// ""` yields an empty string, and the script makes no decision.